On the `vertex` and `foundry` providers, a self-hosted Claude Managed Agents server has no setting to send the `thinking.block_binding` field and the `thinking-binding-controls-2026-08-01` beta, so models that omit thinking text by default drop their earlier reasoning without an error. The same loss occurs wherever the setting is off. Sending the field and the beta, which returns earlier thinking with each call, is possible with `anthropic` and `bedrock` (on by default) and with `gateway` in `format: anthropic-messages` (off by default). The switch is `inference.thinking_binding`, or `CMA_INFERENCE__THINKING_BINDING`.